Letting every Claude user sign in, instead of only the test users, requires publishing your Sign in with Claude OAuth app (beta) for Anthropic's review. Begin by saving pending edits on each tab, because unsaved changes stop the Claude Console from publishing. The submission dialog box can ask for up to three things: domain proof under **Prove your domain**, a choice of connectors under **Include your connectors**, and acceptance of terms by checkbox. The same label opens this dialog box from the app's page and completes it at the end: **Submit for review**.